Loopio is an AI-powered platform for responding to RFPs (requests for proposal) and proposals, according to its listing in the Claude Marketplace. The Loopio plugin connects Claude to that platform. Through it, Loopio says, users can securely access and manage their content Library, and they can coordinate and respond to Loopio Projects with Claude. The plugin has one stated prerequisite: an active Loopio subscription is required to use it.